**Turquoise: a healthcare pricing plugin for Claude**

Turquoise is a plugin listed in the Claude Marketplace on claude.com. It connects Claude to the healthcare pricing data of Turquoise Health, which the listing describes as proprietary. The listing's tagline reads "Query Turquoise's proprietary healthcare pricing data."

Once Turquoise is connected, a user can do three kinds of work. The first is searching across healthcare entities. The second is exploring how those entities relate to each other. The third is analyzing in-network rates across service categories. An in-network rate is the price that applies when a healthcare provider belongs to a health plan's network.

The plugin delivers these abilities through tools, which are named functions that Claude can call. Turquoise provides six of them:

- `explore_knowledge_graph`
- `analyze_medical_rates`
- `analyze_drug_rates`
- `analyze_professional_rates`
- `analyze_lab_rates`
- `analyze_devices_rates`

The names fall into two groups. One tool, `explore_knowledge_graph`, begins with "explore" and refers to a knowledge graph, a structure that records entities and the links between them. The remaining five follow a shared pattern: each begins with "analyze", ends with "rates", and carries one distinguishing word in the middle, namely medical, drug, professional, lab or devices. The last of these is spelled in the plural, as `analyze_devices_rates`, while the drug and lab tools use singular nouns.